Architecture diagrams, sequence diagrams and flowcharts are among the things that a Claude user can create through a marketplace plugin, along with mind maps, wireframes and interactive UI designs. All six formats appear together in a single listing on claude.com, which presents them as what the plugin can create. That listing belongs to the Whimsical plugin for Claude.